# Four plausible cost assumptions, checked against Claude API measurements

**"A small table can simply go in the prompt."** Anthropic asked 25 aggregate questions about a CSV of 1,862 rows, with a 4,000-token output cap and no prompt caching. With the data in context, three Claude Sonnet 5 runs scored 6, 7, and 7 correct, averaging 26.7%. The runs had thinking turned off, since the in-context approach could not finish at the default. The alternative tested was uploading the CSV through the Files API and using the `code_execution_20260120` tool.

**"An animated GIF costs more tokens than a still."** As image input, only its first frame is used by the Claude API. A PNG of that frame has an identical input token count.

**"The 5-minute prompt cache is always cheaper."** Prompt caching keeps a repeated prefix for 5 minutes or 1 hour. On a 20-issue triage job with Claude Sonnet 5, at a cache read price of $0.20 USD per million tokens, the short duration cost $0.60 USD a session without pauses, against $0.70 USD for the long one. Pausing 10% of turns raised those to $0.99 USD and $0.71 USD. At 5% they tied, $0.69 USD and $0.70 USD, because the randomly chosen pauses fell where prefixes were small.

**"Pinging the cache beats paying for an hour."** Such pings are keep-alive requests, sent with `max_tokens: 1` to refresh the 5-minute cache. For Claude Sonnet 5 and Claude Opus 5, the 1-hour duration is the setting to use. Keep-alives saved 7.7% on Claude Sonnet 5 at 5% of turns paused, about nothing at 10%, and no measurable amount on Claude Opus 5 at either share. Both models paid more for them when every turn followed a pause of 6 minutes or longer.